**Cloud scheduled tasks versus Desktop local tasks**

A cloud scheduled task, formerly called a routine, is a Claude Code task that runs even when your computer is off and that can also start on an API call or a GitHub event. Create one instead of a Desktop local scheduled task whenever the work needs either of those abilities. A local task fires only while the Desktop app is open and the computer is awake.